**What has to be in place on the Claude side before I start connecting Ping Identity for SSO?**

Check two things about your organization first. It must be on a Claude Team plan or Enterprise plan, or be a Console organization that has a parent organization. A Console organization without a parent organization doesn't meet the prerequisite. Second, your domain must already be verified in Claude's Identity and access settings. Both conditions apply whether you use PingOne or PingFederate as the identity provider. If the domain isn't verified yet, the Claude Help Center article "Set up single sign-on" covers the full setup path, including domain verification, and "Important considerations before enabling SSO" explains the parent organization requirements for Console.